**Q: I'm new to Zoom's Video SDK on Windows and want my app to pass its own little messages between people in a session. Is there sample code for that anywhere in the Zoom plugin for Claude?**

Yes. The Zoom plugin, kept under `partner-built/zoom-plugin` in Anthropic's knowledge-work-plugins GitHub repository, includes a Zoom Video SDK for Windows example page titled "Command Channel". It gives complete working C++ code for custom command messaging between participants: a `CommandHandler` class in `CommandHandler.h` and `CommandHandler.cpp`, plus a delegate class that uses it. The page lives at `skills/video-sdk/windows/examples/command-channel.md` inside the plugin. It also names an official sample, `VSDK_CommandChannel`, which is in the zoom/videosdk-windows-rawdata-sample repository on GitHub (https://github.com/zoom/videosdk-windows-rawdata-sample).